Suppose a developer runs an `ant beta:worker` command for a self-hosted Claude Managed Agents server in a terminal where `ANTHROPIC_BASE_URL` is missing. The `ant` CLI can direct the request to `api.anthropic.com` instead of the organization's server, and any key in the request goes with it. If the worker's environment key was sent there, the remedy is to replace that environment key.